Every plugin in Anthropic's anthropics/knowledge-work-plugins repository follows the same structure: a manifest, a file of tool connections, a folder of slash commands and a folder of skills.

```
plugin-name/
├── .claude-plugin/plugin.json   # Manifest
├── .mcp.json                    # Tool connections
├── commands/                    # Slash commands you invoke explicitly
└── skills/                      # Domain knowledge Claude draws on automatically
```

All components are file-based markdown and JSON, with no code, no infrastructure and no build steps.